**Q: Can D&B Finance Analytics actually change anything in my portfolio from Claude, or only report on it?**

It can take action as well as report. The Claude marketplace listing for D&B Finance Analytics names "Take action on portfolio" as a use and gives this example request:

"Create a folder named [Folder Name], move [Company Name] to the folder and assign Alert Profile [Alert Profile Name] to the folder."

That single prompt asks for three steps: making a folder, moving a company into it, and attaching a named Alert Profile to the folder. The listing's tools include `list_folders` and `manage_folder`. A D&B Finance Analytics license is required.